A user's mod can load in Claude Code even though the organization's policy mod would have stopped it. This happens when the check itself breaks: an exception thrown inside the check, or a check that runs past its time limit, makes Claude Code skip that hook. With the hook skipped, nothing from the policy mod blocks the load, a behavior called failing open. The hook in question is the policy mod's handler for `plugin.register`, the event sent when another mod is about to load.